**A hard ceiling per request when Claude is thinking**

*Need a guaranteed upper bound on generated tokens per call, reasoning included. What enforces that? Does it span my whole tool loop?*

`max_tokens` enforces it. On the Claude API it's a hard limit on thinking and text together, so one request can't generate more than that number across both.

It doesn't span the loop. Each request of a tool loop has its own `max_tokens`, so a loop of five requests gets five separate limits, and the value caps each call rather than the task.

Leave headroom when you choose the number. Thinking and the answer share the allowance, and a limit that's too low cuts off the answer.